The zoom-meeting-sdk-macos skill in the Zoom plugin for Claude routes to supporting files through a numbered "Start Here" list. It begins with `macos.md` and continues through the lifecycle workflow, architecture, a join/start example pattern, high-level scenarios, a macOS reference map, environment variables, versioning and compatibility, and troubleshooting of common issues. The files, in order:

```
macos.md
concepts/lifecycle-workflow.md
concepts/architecture.md
examples/join-start-pattern.md
scenarios/high-level-scenarios.md
references/macos-reference-map.md
references/environment-variables.md
references/versioning-and-compatibility.md
troubleshooting/common-issues.md
```